**Getting all managers onto one ladder for calibration**

Calibration compares apples to apples when every manager's drafts are written against the same career ladder. An org using Claude Cowork can reach that consistency by passing around one skill that already holds the career framework, the evidence sources and the tone. That skill is a customized `/performance-review`, adapted from the Human Resources plugin by one manager and then shared with the others.